While building a trip-planning assistant that alternates between `claude-opus-5` and `claude-fable-5-1`, a developer wonders how the Claude API can tell which model wrote each piece of earlier reasoning in the stored history. She considers adding a label of her own to every replayed turn so the API can work it out.

The API already has that information. Each `thinking` block, which holds the model's reasoning, comes with a `signature`, and the signature records three things: the model that produced the block, the conversation record, and the previous thinking block. On replay, the API uses the producing model to decide whether the current model can read the block, and then checks that the conversation before it is unchanged. Her planner only needs to send the blocks back with their signatures as received; no extra label is required for these checks.